Work can begin again the moment a server comes up on a restored self-hosted Claude Managed Agents database. Whether you need to guard against this depends on the release that produced the backup: anything older than 0.20.0 needs no action. From 0.20.0 onward, pause the scheduled deployments and end the workflow runs that must not continue while the server is still down.